Each autumn Tomasz fields the same round of benefits questions, and each new Claude chat starts with him attaching the same plan summaries and pasting the same paragraph of ground rules from a note on his desktop.

What he needs is a Claude project. A project keeps the files and instructions a person reuses in one place, and every chat started inside it uses them. Tomasz can create one for benefits enrollment, add the plan documents as files, and put his ground rules into the project's instructions. From then on he starts his benefits chats in that project, because those are the chats that draw on its contents. HR teams can make projects for other recurring work too, including the employee handbook, onboarding, or a review cycle.